# Decision guide: what Claude Code 2.1.353 changed for your provider

Some changes in Claude Code 2.1.353 (December 18, 2026) depend on how you reach Claude. Use the cases below to decide what to expect.

**Do you use auto mode on any provider?** Then Claude is shown the block rules from your settings: `permissions.deny`, `autoMode.soft_deny` and `autoMode.hard_deny`. The release made this change on every provider, with the aim that Claude collides with those rules less often.

**Are you on Bedrock, Vertex or Foundry?** Two improvements named these platforms:

- Auto-compact stopped starting too late when a conversation holds code or non-English text, and Claude reads messages sent during it right after.
- In VS Code, Claude's tool for listing your open tabs began to work there. The tool for reading recent terminal commands was not part of that extension to these platforms.

**Is telemetry turned off?** The same auto-compact improvement applies. In VS Code, both tools, the one for open tabs and the one for recent terminal commands, were changed to work with telemetry off.

**Are you on a third-party provider?** Two display changes skip you. Elsewhere, they behave as follows:

| Change | How to turn it off |
|---|---|
| Dialogs such as `/model` dim the transcript in fullscreen | `CLAUDE_CODE_DIM_BEHIND_DIALOGS=0` |
| Invisible characters show as `U+` codes, which are included in copied text | `CLAUDE_CODE_SHOW_HIDDEN_CHARACTERS=0` |